**Worked example: inspecting API requests in Claude Code 2.1.300**

An engineer wants to understand how a Claude Code session wrote to the prompt cache and what one particular request contained. Version 2.1.300 offers three relevant changes.

First she opens her OpenTelemetry data. The `api_request` event now carries two fields that split cache writes by lifetime:

```
cache_creation_5m_tokens
cache_creation_1h_tokens
```

Her trace spans also carry attributes from the OpenTelemetry GenAI semantic conventions, among them `gen_ai.provider.name`, `gen_ai.conversation.id`, `gen_ai.tool.name` and `error.type`. With these she can read the provider, conversation, tool and error type from spans that carry them.

Next she wants a colleague to reproduce one request. Local session transcripts in 2.1.300 also record each API request's system prompt, tools and parameters. If she chooses to share the transcript, it holds enough to reproduce the request exactly.

Finally she considers how the request was sent. Since 2.1.300, large requests to api.anthropic.com use gzip compression, and they do so even when telemetry is disabled. A colleague who has telemetry switched off therefore still sends compressed large requests. To run a session without that compression, she sets the variable that turns it off:

```bash
CLAUDE_CODE_GZIP_REQUEST_BODIES=0 claude
```